Remove a Telemetry Destination Workspace, a beta endpoint of the Claude API, cuts off a workspace's telemetry when the destination uses an `include` list. Under `include`, the listed workspaces are the ones whose spans reach the destination. Once `DELETE /v1/organizations/telemetry_destinations/{destination_id}/workspaces/{workspace_id}` succeeds, the removed workspace's spans stop going there. The outcome depends on the kind of list: with `exclude`, the same call has the opposite effect.